Mei maintains a database connector and wants to help turn an idea for the Model Context Protocol (MCP) into a written proposal with running code behind it. She is not after another round of talk; she wants to ship something with others.

An MCP Working Group (WG) is the fit. SEP-2149, the governance proposal created on 2025-01-15 and now Final, defines Working Groups as the groups that produce concrete deliverables: SEPs (Specification Enhancement Proposals), reference implementations and code. The other group type, the Interest Group, centers on discussion instead. Mei should look for a Working Group whose scope covers her idea, and she should plan to do real work there, since active contribution is expected. SEP-2149 records the design as accepted; the current MCP specification and its changelog hold the authoritative requirements.